**What is `NODE_UID` in the SPIRE `parentID`? I assumed it identified my whole cluster.**

It identifies one node. When you register a pod in SPIRE so that it can call the Claude API through Workload Identity Federation, you may see a parent like this:

```text
spiffe://prod.example.com/spire/agent/k8s_psat/prod-cluster/NODE_UID
```

That value is the auto-generated agent ID of a single node, even though the cluster name appears in the path. `NODE_UID` is a placeholder for the node's Kubernetes UID, which this command prints:

```bash
kubectl get node <node-name> -o jsonpath='{.metadata.uid}'
```

For cluster-wide registration, parent the entry to a SPIRE node alias instead. The entry then matches workloads on every node, which is the approach the SPIRE Kubernetes quickstart takes.